A startup founder is building a React app with a login system. Before installing an advisor for Claude Code, she wants a concrete idea of what it might say about a project like hers.

The marketplace listing for the Claude Code Setup plugin on claude.com gives two examples of its stack-specific suggestions, and both touch her case. For React projects, the example is recommending Playwright MCP, which falls under MCP servers, one of the plugin's five recommendation categories. When the plugin detects authentication code, the example is recommending security-reviewer subagents. Claude Code Setup reaches such suggestions by examining package.json, language files and directory structure. She can see what it proposes for her own app by asking "recommend automations for this project".